**Q: For Seer to go all the way from spotting a bug to opening a pull request, Sentry must have written its own agent runtime, right?**

No. Sentry, the software monitoring company, built that end-to-end automation on Claude Managed Agents, which Anthropic describes as a suite of composable APIs for building and deploying cloud-hosted agents at scale. With it, Sentry built the infrastructure for its AI debugging agent, Seer, to go from bug detection to a merge-ready pull request without creating a custom agent runtime from scratch. Anthropic's case study on Sentry adds that the team didn't have to build a coding agent or the infrastructure to support one.